**Our Console admin key pulls the Activity Feed fine. Next ticket is exporting projects and Cowork sessions. Same key?**

No. Within the Compliance API, a Console Admin API key (`sk-ant-admin01-...`) reaches the Activity Feed and Safety Cases and nothing more. For Safety Cases, the key has to be created while the Safety Cases API is available.

Projects and sessions (in apps such as Cowork and Claude Code) take a Compliance Access Key, which starts with `sk-ant-api01-`. The same goes for chats, files, users, organization metadata and organization settings.

Check your eligibility before scoping the ticket. Compliance Access Keys are available only to organizations that are part of a Claude Enterprise tenant, so a standalone Claude Console organization on the Claude API can't get one.